A provisioning specialist is building the standard image for new developer machines. Some run Linux, and others run Windows with a Linux distribution inside it. She wants to know whether any extra software has to be included before the company's Claude Code configuration goes on.

Two packages are needed. The HIPAA settings example in the anthropics/claude-code repository, a sample `managed-settings.json` and `managed-mcp.json` that limit how session content can leave a developer's computer, lists this among the steps to complete before deploying: on Linux and WSL2, install bubblewrap and socat.

The step covers her Windows machines too, because the README directs Windows users to run the terminal in WSL2 with the full settings file inside the distribution. The sandbox can't run on native Windows or WSL1. She adds bubblewrap and socat to the Linux image and to the WSL2 setup.